Ji-woo Han, a junior associate at a small Seoul firm, spends most evenings digging through past rulings and preparing filings after a day of client meetings and court appearances. She wonders whether a Korean-market AI tool exists for this kind of work.

Anthropic's customer case study on Law&Company describes one. Law&Company, a small South Korean legal company, built SuperLawyer on the Claude Platform, and the case study calls it South Korea's first AI legal assistant. Its purpose is to help lawyers cut the time they spend on legal research and document preparation while maintaining high accuracy for sensitive legal work. The case study frames the problem much as Ji-woo experiences it: for many firms a single case takes hours of research and document preparation, which creates bottlenecks that limit how many clients they can serve.